**Is it safe to experiment with the retention setting?**

*I'd like to try a really short `risk_detection.retention_age` on our self-hosted Claude Managed Agents server, just to see what happens. If I don't like it, I can turn risk detection off and stop the cleanup, yeah?*

That won't stop it. Deletion of reviews and past checks begins about a minute after you apply the change, keeps going if you turn off risk detection, and can't be reversed.

A very short value isn't ignored either. When `risk_detection.serve` is unset and the server offers risk detection, the server substitutes `672h` for any shorter value and still deletes data. If you set `serve: true` yourself, a value under `672h` prevents the server from starting.